**`modelPricing` rows keyed by a gateway alias or other ID**

An `overrides` row in Claude Code's managed `modelPricing` setting (v2.1.242 or later) can use a key that isn't a built-in model's ID, such as a gateway model alias. Claude Code applies that row's rates to that one ID and no other. A model ID can match such a key exactly while also falling under a row keyed by a built-in model's ID. In that case Claude Code uses the exact match.